**One sandbox values file lacks `dispatcher.retentionDays`. Add it?**

*Preparing a Kubernetes rollback of self-hosted Claude Managed Agents, I found that some of our sandbox values files set a retention period and others don't.*

Leave the files without it alone. On Kubernetes, you edit only the old and new sandbox values files that already set `dispatcher.retentionDays`.

That setting controls idle cleanup, which deletes a session's `/workspace` files after a set idle time, and `0` turns it off. First write down the value from the new release's sandbox values files, so you can put your limit back later. Then change it to `0` in each file that sets it, in both releases, so cleanup stays off whichever release starts.

Docker Compose differs: there, `CMA_SANDBOX_WORKSPACE_KEEP=0` goes in both `.env` files, and you add the line if it's missing.